**Q: Should I be storing the current directory and env vars in my own variables and replaying them before each command Claude sends?**

One persistent session already holds them. For the Claude API's bash tool (`bash_20250124`), your application keeps a single bash process alive and sends every command to it, which preserves the working directory and environment variables between tool calls. Take this Python list of commands:

```python
commands = [
    "cd /tmp",
    "echo 'Hello' > test.txt",
    "cat test.txt",  # The session is still in /tmp
]
```

Run in the same session, the third command executes in `/tmp` and reads the file the second one wrote. This state lives on the client side, so maintaining the shell between turns is your application's responsibility.